**Code review: a VoyageAI embedding notebook (Python) for a Claude API RAG project**

The notebook under review produces text embeddings, numerical representations of a text's meaning, for a retrieval-augmented generation (RAG) pipeline. It has two cells.

```bash
%pip install voyageai
```

```python
from dotenv import load_dotenv
import voyageai

load_dotenv()
client = voyageai.Client()

def generate_embedding(text, model="voyage-3-large", input_type="query"):
    result = client.embed([text], model=model, input_type=input_type)
    return result.embeddings[0]

embedding = generate_embedding("That movie wasn't great")
happiness = embedding[0]  # how happy the text is
```

**Install cell: approved.** `%pip install voyageai` is the command that installs the VoyageAI Python library in a notebook.

**`generate_embedding`: approved.** The text is handed to `client.embed` inside a list, the defaults are `model="voyage-3-large"` and `input_type="query"`, and the function returns `result.embeddings[0]`. Callers receive what an embedding model outputs for a piece of text: a long list of floating-point numbers, each from -1 to +1, that reflect different qualities or features of the input.

**`happiness = embedding[0]`: remove.** This line treats the first number as a known measurement. Each value is essentially a score for some quality of the text, but nobody knows precisely which quality a particular value scores. The model learns what each dimension means while it is trained, and that meaning isn't directly interpretable by people. "How happy the text is" works only as a conceptual illustration, so the variable name and the comment claim something the code can't support.